**`LoginFail_*` codes 0 to 6 in the Zoom Windows Meeting SDK**

The `LoginFail_*` values are the login error codes of the Zoom Windows Meeting SDK. The partner-built Zoom plugin's troubleshooting guide (SDK v6.7.2.26830) gives the first seven as follows:

| Code | Name | Meaning |
|---|---|---|
| 0 | `LoginFail_None` | Initial status |
| 1 | `LoginFail_EmailLoginDisable` | Email login is disabled |
| 2 | `LoginFail_UserNotExist` | User does not exist |
| 3 | `LoginFail_WrongPassword` | Incorrect password |
| 4 | `LoginFail_AccountLocked` | Account is locked |
| 5 | `LoginFail_SDKNeedUpdate` | SDK version is unsupported |
| 6 | `LoginFail_TooManyFailedAttempts` | Too many failed attempts |